Real-time diet quality scoring based on Harvard's Alternate Healthy Eating Index is one of the features claimed for Alma, an AI nutrition coach with a listing in the Claude marketplace. The same listing says the coach keeps track of the food a person eats and watches more than two dozen micronutrients, stated as 25+, in each meal.